**Q: So I've got two rent rolls for one property, from different dates. My understanding is that the Radix Underwriting plugin for Claude can line them up and tell me what moved. Have I got that right?**

A: Yes. The plugin's `rent-roll-compare` skill compares two rent rolls for the same Radix deal, taken at two as-of dates, and reports what changed between them. An as-of date is the date that a rent roll reflects. According to the Claude marketplace listing, the report includes occupancy, move-ins and move-outs, renewals vs. new leases, lease trade-out, rents vs. market and concessions. The condition to keep in mind is that both rent rolls belong to the same Radix deal.